A payroll-software team needs evidence before its lead will approve roomier replies for a bug-fixing agent. Anthropic measured `max_tokens`, the cap on a single response, on an internal repository-task benchmark, with one attempt per task, each model at its default effort on the Messages API, and list prices:

| Model | `max_tokens` | Solved | Cost per solved task |
| --- | --- | --- | --- |
| Claude Opus 5.5 | 16,384 | 57.6% | $5.38 USD |
| Claude Opus 5.5 | 64,000 | 75.6% | $5.38 USD |
| Claude Fable 5.2 | 16,384 | 20.3% | $27.96 USD |
| Claude Fable 5.2 | 64,000 | 77.4% | $24.42 USD |

Both models solved more at 64,000 without paying more per solved task, which supports that value for agentic work. The models were measured in separate runs, so only caps within one model should be compared.